**Checking whether a missing Claude Code mod toast was ever raised**

A toast that never shows in an interactive terminal session may have been refused outright, for instance because `timeoutMs` wasn't a whole number of milliseconds from 1 to 60000. Claude Code's debug log (from `claude --debug`) separates the cases. A refusal looks like `first-mod: $.ui.toast dropped: timeoutMs is a whole number of ms, 1 to 60000`. A call that went through is recorded with the mod's name and message, as in `$.ui.toast (first-mod): build finished`.